Handling people's money calls for a system that can be audited, and Rocket Money built two mechanisms toward that end. One is structured outputs, which allow evaluation against deterministic results so that no model has to grade its own work. The other is classifier fall-throughs, which stop off-topic requests at an early stage and keep conversations on financial matters. Both are part of the architecture of Rowan, the company's Claude-based agent.